**Q: I opened my server's entry on the Connectors page and there's no Client ID box anywhere. Did I miss a permission?**

Check the entry's **OAuth** menu. In the Enterprise Admin Console (claude.ai → **Organization settings** → **Connectors** under **Desktop 3P**), each remote entry under **Managed MCP servers** for Claude Desktop has that menu, and the OAuth fields appear only when it is set to **Bring your own client**. That covers **Client ID**, **Client secret**, **Authorization server**, **Scope**, **Tenant ID** and the rest. After you switch the menu, enter in **Client ID** the client ID of the OAuth client that you registered at the server's identity provider, meaning the OAuth service that the server's vendor runs, such as Google or Box.